Discard and resend is the right reaction to some dropped Claude Messages API streams, even though most interrupted streams can be continued from the text already received. The deciding question is what the request used. When it used structured outputs or strict tools, the client should drop the incomplete result and submit the same request a second time. Feeding the fragment back with an instruction to carry on, which is the capture-and-resume method for Claude 4.6 and later models, is not to be used for those streams.